# How to plan fallback credit retries after a refusal (Python SDK)

Fallback credit is a Claude Platform beta (header `fallback-credit-2026-07-01`) that bills a retry on another model at cache read prices when the retry carries the credit token from a refusal. These steps prepare the retries for a supported model such as `claude-opus-5-5`.

**1. Detect the refusal.** Check that `response.stop_details` exists and that its `type` is `"refusal"`.

**2. Read the token.** It is in `stop_details.fallback_credit_token`. A refusal may come without one, so test it before planning any attempt that depends on it.

**3. Build a continuation.** A continuation lets the fallback model pick up the partial response. It is an `assistant` message made from the refusal's content blocks, without `tool_use` blocks, and with trailing whitespace removed when the final block is text.

```python
def continuation(content: list[BetaContentBlock]) -> BetaMessageParam:
    blocks = [block for block in content if block.type != "tool_use"]
    if blocks and blocks[-1].type == "text":
        blocks[-1] = blocks[-1].model_copy(update={"text": blocks[-1].text.rstrip()})
    return {"role": "assistant", "content": blocks}
```

**4. Queue the attempts in order.** The continuation with the token goes first, the original request with the token second, and the original request with no token last. Leave out the last one when server tools have already run.

```python
details = response.stop_details
if details and details.type == "refusal":
    token = details.fallback_credit_token
    attempts = []
    if token:
        if details.fallback_has_prefill_claim is not False:
            attempts.append(([*messages, continuation(response.content)], token))
        attempts.append((messages, token))
    types = {block.type for block in response.content}
    if types.isdisjoint({"server_tool_use", "mcp_tool_use"}):
        attempts.append((messages, None))
```

The test `is not False` is deliberate. Some cloud platforms can omit `fallback_has_prefill_claim`, and a missing flag should still lead to a continuation attempt. Only an explicit `false` skips it.